Mei leads a mobile team whose work on Bitrise includes CodePush deployments. Over a typical month she has to make a new one, check what exists, change one, promote one, undo a bad one and remove one that is no longer needed. She asks whether an AI assistant has a handle on each of those steps.

The Bitrise MCP plugin, listed in the Claude marketplace, includes seven tools for CodePush deployments. Creation is `codepush_create_deployment`. For looking things up, `codepush_get_deployment` concerns a single deployment and `codepush_list_deployments` concerns the list of them. Changes go through `codepush_update_deployment`. Promotion has `codepush_promote_deployment`, rolling back has `codepush_rollback_deployment`, and removal has `codepush_delete_deployment`. Every task on Mei's monthly list therefore has a matching tool name, and each name begins with the prefix `codepush_`.